When its main model is busy, a crossword-hint service falls back from Claude Opus 5.6 to Claude Opus 4.5. During testing, every fallback request on the Claude API comes back with a 400 error, although the prompt is identical. The retry code copies the original request, including `inference_geo: "us"`, and swaps only the model.

The copied parameter is the cause. `inference_geo` selects where inference runs, and support for it begins with Claude 4.6. A request that includes it on an earlier model, such as Claude Opus 4.5 or Claude Haiku 4.5, returns a 400 error.

One fix is to drop the parameter whenever the fallback is older than Claude 4.6. Those models are always billed at standard pricing, without the 1.1x US-only multiplier. The other is to fall back to a Claude 4.6 or later model, which accepts the parameter.